**Agentic coding**

Agentic coding is a workflow in which the AI can read files, run commands, and make changes autonomously. Meanwhile, the user watches, redirects, or steps away. The term stands in contrast to chat-based assistants, which respond only with text that the user must apply themselves. Claude Code is agentic because it has tools that let it act, not just advise.